**Q: I assumed a URL elicitation could carry any link, so my server sends a custom app scheme. Why won't the MCP Inspector open it?**

The MCP Inspector (v2) opens URL elicitations, in which a server asks for a URL to be opened, only when the scheme is `http` or `https`. Every other scheme is refused, custom ones included, and the Inspector shows the reason for the refusal.

This follows from how the Inspector treats servers under test. It is built to connect to servers nobody has vetted, so what they send is handled as hostile. To get the elicitation to open in the Inspector, have your server send an `http` or `https` URL.